The graphing skill in Anthropic's claude-tag-data-viz plugin has Claude write interactive HTML charts as Recharts components in plain `React.createElement`, with no JSX and no build step. Recharts is taken from `window.Recharts`, and the component is mounted on the `root` element:

```javascript
var e = React.createElement
var R = window.Recharts
// ...define App, then:
ReactDOM.createRoot(document.getElementById("root")).render(e(App))
```

The component text is passed to `ck.write_html`, the packaging function of the skill's chartkit module. Claude is told to substitute real colors from the theme into the component and to keep `isAnimationActive: false`, so the chart is complete the moment the file opens.